**An admin saved edits to our organization plugin in claude.ai, but members still get the version I picked through the Plugins API. Also, a build that was waiting on its scan never went live. Bug?**

Neither is a bug. Both follow from a successful served-version change, `POST /v1/organizations/plugins/{plugin_id}`, in the Claude Enterprise Plugins API.

First, that request sets the plugin's pin through the API. From then on, saves in claude.ai leave the served version alone until someone chooses a version in claude.ai or a publish into the plugin goes through. The plugin remains pinned in both cases.

Second, the request cancels any wait. The build that was waiting for its content scan is still stored, but it is served only if someone chooses it.